The status column in the review table of clinical-note-extract, a skill in the healthcare plugin of Anthropic's anthropics/healthcare repository, uses four markers for fields that are not null. `✓` means the field is populated. `✓ validated` means a code was confirmed via MCP. `⚠ range` marks a numeric value that is out of bounds. `⚠ unvalidated` marks a code-typed field for which MCP was unavailable or found no match. In the skill's sample table, the variable `primary_dx_icd10` with value J44.1 carries `✓ validated`.